**Turning an authorization code into a FHIR access token**

To obtain `access_token`, `token_type` (Bearer), `expires_in` and `scope`, plus context such as `patient` and `encounter`, an app sends the token endpoint a POST encoded as `application/x-www-form-urlencoded`. The body holds `grant_type=authorization_code`, `code`, `redirect_uri` and `client_id`. The code reaches the app on its callback, next to `state`:

```
GET https://app.example.com/callback?code=auth_code_here&state=xyz789
```

This exchange makes up the final steps of the SMART on FHIR EHR launch flow, as described in `smart-auth.md` in Anthropic's Claude for Healthcare plugin.